Only the opening frame of an animated image gets used by Claude, since animations are unsupported and later frames are left out. An animated GIF is therefore accepted but treated as a still picture. Before sending any picture, a developer should confirm that it is a JPEG, PNG, GIF or WebP file. The matching media types that Claude supports are `image/jpeg`, `image/png`, `image/gif` and `image/webp`.